Lucía fixed a wrong mileage rate in her company's expense plugin and pushed the commit. A day later, colleagues using Claude Desktop on 3P still have the old version.

The plugin ships through a git plugin marketplace, a repository with a `marketplace.json` catalog, and how an update reaches devices depends on whether that marketplace is pinned. A pin sets exactly which version devices get; for git, it is a full commit SHA in the entry's `ref`.

Publishing starts the same way in both cases: push the change to the branch, or move the tag. For an unpinned marketplace, that is the whole job. Lucía's marketplace is pinned, so devices stay on the old commit until an administrator sets `ref` to the new commit SHA and deploys the configuration.